An Account ID is the extra value required when a Zoom integration uses Server-to-Server (S2S) OAuth. It comes on top of the general requirements for Zoom OAuth, which are an app created in the Zoom Marketplace (marketplace.zoom.us) together with its Client ID and Client Secret. This checklist of prerequisites comes from `zoom-oauth`, the authentication reference skill in the Zoom plugin within anthropics/knowledge-work-plugins.